Before an MCP (Model Context Protocol) server is connected to Claude or another application, its functionality can be checked separately. Doing so surfaces problems at an early stage and saves development time. For servers built with the Python MCP SDK, the browser-based environment where this pre-integration testing is done is the MCP Inspector.